A junior developer named Aiko is building an internal "remove this bot from this project" button for her robotics company, and she needs to know what information the button must collect.

Two values identify the target. The Claude API's Delete Service Account Workspace Member endpoint takes two path parameters, both strings: `workspace_id`, the ID of the workspace, and `service_account_id`, the ID of the service account. Each goes directly into the URL:

```
DELETE /v1/organizations/workspaces/{workspace_id}/service_accounts/{service_account_id}
```

The workspace ID comes first and the service account ID comes last. Workspace IDs are tagged in the form `wrkspc_...` and service account IDs in the form `svac_...`, which helps Aiko spot swapped values. Her backend authenticates the call with an OAuth access token that has the `org:admin` scope rather than an Admin API key.